Before rolling out a tool to his team, an IT administrator named Kwame asks what it reports about its use and whether that can be stopped.

The code-modernization plugin for Claude Code collects usage counts, in whole numbers only, and a switch turns them off. The 1.0.0 changelog lists what is counted: which commands run, how far a system gets, what the plugin runs on and which kinds of failure happen. What it runs on covers the operating system, python status and path problems on Windows. The failure kinds are python missing, blocked by a permission rule, model errors and the plugin's own script errors. Once per version and machine, at session start, the plugin also says what it runs on. Kwame can find the details in the Telemetry section of the plugin's README.